Knowing which corporate filings come due over the next 30/60/90 days requires a deadline for every combination of legal entity and jurisdiction. In Anthropic's anthropics/claude-for-legal repository on GitHub, that calculation starts from the company's entity table and is stored in a maintained YAML file, `compliance-tracker.yaml`. The tool responsible is entity-compliance, a tracker skill packaged with the Corporate Counsel plugin, whose directory name is corporate-legal.